**Checking Claude's facts when the stakes are high**

Before relying on a Claude answer for work where a mistake would be costly, confirm the important facts yourself through independent means. Turning on web search grounds the response in current information, and a request for citations or for a stated confidence level gives you more to judge by. These habits address one particular problem, which is that Claude occasionally produces plausible, confident-sounding information that turns out to be wrong, especially on niche topics or specific facts.